Food hygiene ratings sit beside parliamentary bills, members and the national data catalogue in the United Kingdom collection of one government open data service. Those four items are what the service lists for the UK. A Claude user who wants to query them will find the service in the claude.com marketplace under the name Twinkle Hub.